The SDK Quickstart is an example document in the RTMS skill of the partner-built Zoom plugin for Claude, kept in the anthropics/knowledge-work-plugins GitHub repository at `partner-built/zoom-plugin/skills/rtms/examples/sdk-quickstart.md`. It presents the official `@zoom/rtms` SDK as the fastest way to receive Zoom RTMS media, meaning the audio, video, transcript, chat and screen share data of a Zoom session. The document walks through installing the package, setting credentials, handling webhook events and configuring media parameters.